**I scheduled a compaction in my Go tool runner, the run ended, and no summary ever showed up. I thought it always compacted before stopping?**

Not in every case. The Anthropic Go SDK's tool runner can skip a compaction scheduled with `CompactBeforeNextTurn()` (the `compact-2026-09-04` beta), depending on how the run ends.

Check stderr first. The runner skips the compaction and prints a warning there if the final turn was cut short with tool calls that never ran, for instance on a `max_tokens` stop. With the resumption beta, the same happens when the last complete block of that turn is thinking, or is a server tool's call or result.

The pending compaction is also skipped when the run stops at `MaxIterations`, the cap on API calls, or when your own code stops iterating.